**The Covered Model retention rule on Bedrock**

A Covered Model on Amazon Bedrock comes with a 30-day data retention requirement, waived only for customers who qualify to use it with zero data retention. Claude Opus 5.6 is one such model. Without confirmation from Anthropic or AWS that the account can use it with zero data retention, Claude Opus 5.6 runs solely in a data retention mode that keeps prompts and responses, `aws_review` being one example. Your account team can tell you whether you qualify.